**Success output of `claude update` and `claude install`**

`claude update` succeeded when it prints a line ending with `to version <new version>`. `claude install` succeeded when it prints `Claude Code successfully installed!`. These two outputs let you confirm that a rerun of either Claude Code command worked, for instance after an earlier attempt failed with `Release verification failed for Claude Code`.